**Memory store `name`**

`name` is the human-readable label of a Claude API memory store, the workspace-scoped container for agent memories created with the beta endpoint `POST /v1/memory_stores`. It is a required string with a minimum length of 1 and a maximum length of 255 characters. Control characters are not allowed in it. The value does not need to be unique, so several stores in one workspace may carry the same name.